Pointing a Claude API Messages request at an Agent Skill and describing the Skill resource itself are two different jobs, and the Claude SDKs give them separate types. Non-beta code uses `ContainerSkill` for the reference and `Skill` for the resource. The beta types follow suit on releases that no longer send `skills-2025-10-02`, including Java 2.59.0 and C# 12.44.0: `BetaSkill` there means the resource. Code that annotated a container reference as `BetaSkill` keeps the same `type`, `skill_id`, and `version` values and changes the annotation to `BetaContainerSkill`.